**So my route uses a hostname, not an IP, but the proxy complains that some IP "is not a private address." First time using MCP tunnels on Claude Platform. What's it objecting to?**

It objects to the address your hostname resolved to. The message `IP validation failed: <ip> is not a private address` means the upstream MCP server resolved outside the RFC1918 private ranges (`10.0.0.0/8`, `172.16.0.0/12`, `192.168.0.0/16`), which are all the proxy dials by default for SSRF protection.

Check whether the logged address really belongs to your server. If it is legitimate, add the narrowest CIDR (address range) that covers it to `upstream.allowed_ips`. Setting that key replaces the RFC1918 default, so also list the private ranges your other upstream servers use. MCP tunnels are in research preview.